**Choosing between Opus 5.6 and Sonnet 5.6 on Microsoft Foundry. Any difference in how they can be hosted?**

Yes. Foundry has two hosting options, Hosted on Anthropic and Hosted on Azure. Claude Sonnet 5.6 is offered with both. Claude Opus 5.6 is offered as Hosted on Anthropic only, so picking Opus 5.6 also picks the hosting option for you.

If you go with Sonnet 5.6, the hosting choice affects some server-side tools. Foundry's Hosted on Azure option has only the basic versions of web search (`web_search_20250305`) and web fetch (`web_fetch_20250910`).